Samuel runs developer tooling at a fintech startup. His release pipeline, written in Rust, should register the company's in-house add-ons in its Anthropic organization, keep them current and retire old ones.

Organization plugins are managed in the Anthropic Rust SDK through the beta resource `client.beta().organization().plugins()`, which has five methods.

Three of them return `BetaPlugin`: `create(PluginCreateParams)` sends `POST /v1/organizations/plugins`, `retrieve(PluginRetrieveParams)` sends `GET /v1/organizations/plugins/{plugin_id}`, and `update(PluginUpdateParams)` sends `POST /v1/organizations/plugins/{plugin_id}`. For an inventory, `list(PluginListParams)` sends `GET /v1/organizations/plugins` and returns `Page<BetaPlugin>`. To retire one, `delete(PluginDeleteParams)` sends `DELETE /v1/organizations/plugins/{plugin_id}` and returns `BetaDeletedPlugin`.

```rust
// params: PluginCreateParams
client.beta().organization().plugins().create(params).await
```

Each listed type is what the pipeline receives after awaiting the call.